Which directory, and which command? A freelancer who maintains a sheet-music shop's catalog agent is rolling back on Docker Compose after seeing `no encryption key is configured`. He has copied the `CMA_STORE__CREDENTIALS_ENCRYPTION_KEY` line to the old `.env` and run `docker compose down` in the old directory. Some secrets may still be unencrypted.

Self-hosted Claude Managed Agents encrypts those leftovers with the server's `reseal` command. It matters because a server with a key can't use unencrypted secrets. Both commands run in the new Compose directory:

```bash
docker compose up --build -d cma-server
docker compose exec cma-server sh -ec '
  case "$(uname -m)" in x86_64) plat=linux_amd64 ;; aarch64) plat=linux_arm64 ;; esac
  exec "/opt/cma-server/bin/$plat/cma-server" reseal -config /etc/cma-server/config.yaml'
```

The first command starts `cma-server`. The second picks `linux_amd64` for `x86_64` or `linux_arm64` for `aarch64` and runs `reseal` with the server's config file. Afterward he redeploys the old release.